Bias and fairness is a suggested success criterion for legal summarization with Claude, and it requires an unbiased, fair depiction of the legal arguments and positions. Readability, another criterion, requires text that is clear and easy to understand. It carries a condition about audience: when the readers are not legal experts, the summary should leave out legal jargon that could confuse them.